The Bonsai plugin for Claude, which connects Claude to Bonsai's CRM (customer relationship management) and business tool for freelancers and consultants, lists thirteen tools whose names start with `create_`. They cover comments, companies, contacts, deals, docs, invoices and their items, notes and note links, projects and their budgets, tasks, and time entries:

```
create_comment
create_company
create_contact
create_deal
create_doc
create_invoice
create_invoice_item
create_note
create_note_link
create_project
create_project_budget
create_task
create_time_entry
```